**`GET /v1/compliance/apps/sessions/remote`**

In the Claude Compliance API, this route is the "List remote sessions" endpoint. A remote session is a Cowork session that runs in an Anthropic-managed cloud environment. The listing covers remote sessions across the organizations the key may read, so the key's read access sets its scope.

```
GET /v1/compliance/apps/sessions/remote
```

Local sessions have a separate listing at `GET /v1/compliance/apps/sessions/local`.